`output_config: { format: ContactInfo }` is the argument that requests typed JSON from the Claude API in the Ruby SDK. `ContactInfo` is a class extending `Anthropic::BaseModel` whose fields are declared with `required`, and the result is read from `message.parsed_output`.

```ruby
class ContactInfo < Anthropic::BaseModel
  required :name, String
  required :plan_interest, String
end

client = Anthropic::Client.new

message = client.messages.create(
  model: Anthropic::Model::CLAUDE_OPUS_5_6,
  max_tokens: 1024,
  messages: [{
    role: "user",
    content: "Extract the details: Maria Lopez asked about the Team plan."
  }],
  output_config: { format: ContactInfo }
)

puts message.parsed_output
```

The call belongs to JSON outputs, the structured outputs feature that sets the format of Claude's response.